The MCP Tool Annotations Interest Group names two related groups in the Model Context Protocol (MCP) community. The first is the Security IG (Interest Group), because trust and sensitivity annotations, proposed in the specification proposal SEP-1913, span both groups' interests. The second is the Skills Over MCP WG (Working Group), because skill-level metadata may interact with tool annotations for discovery and filtering.